A touring band's logistics assistant rebuilds Claude's function list on every turn from whatever screen the manager has open. Claude had started a web search for venue load-in times when the manager switched screens, and the next Claude API request failed with a message ending in ``but no `web_search` tool was provided``.

That search was a server tool still waiting to run: its `server_tool_use` block had no result block yet. A follow-up request has to keep defining a waiting tool, so send the same `tools` array as the previous request. For an MCP tool, whose pending call is an `mcp_tool_use` block, send the same `mcp_servers` as well. The error can instead end with `is not available after the last message`, which has the same cause and fix. Both endings belong to the `was found without a corresponding ... block` error.